A paralegal preparing the team's first regulatory summary wants citations the attorneys can trust, and asks what to do before running it. The cold-start-interview skill of the regulatory-legal plugin, in Anthropic's claude-for-legal repository, tells Claude to advise connecting a research tool before the first digest or gap check. The scripted wording gives the reason: "Without one, I'll flag every citation as unverified — with one, I verify them against a current database."

How to connect depends on where the plugin runs. In Cowork, the paralegal goes to Settings → Connectors. In Claude Code, he authorizes the tool when a skill prompts him. If he skips this step, the digest or gap check comes back with every citation marked unverified.